Higher accuracy and reliability on a complex task can often be gained by making each individual piece of the work easier, at the cost of a longer wait. The added latency comes from making multiple API calls, one separate prompt for each sequential step. According to Anthropic's November 10, 2025 article "Best practices for prompt engineering for 2026", the improvement is often dramatic for complex tasks. The technique that carries this trade-off is prompt chaining.